**Q: A chat message refers to a file. What can I do with that file through Anthropic's Compliance API, and can I look at its details without downloading the whole thing?**

You can. For a file referenced in chat messages, the Compliance API offers three operations keyed by `{claude_file_id}`:

```
GET    /v1/compliance/apps/chats/files/{claude_file_id}
GET    /v1/compliance/apps/chats/files/{claude_file_id}/content
DELETE /v1/compliance/apps/chats/files/{claude_file_id}
```

The plain GET retrieves the file's metadata without downloading its content. The sibling `/content` endpoint downloads the bytes. Take care with the DELETE: it permanently deletes that specific file, and the operation is destructive and cannot be undone.